**Model support for `system.message` in Claude Managed Agents**

The `system.message` event, which appends system-level context to a Managed Agents session (beta) for the present turn and later ones, is available on these models:

- Claude Fable 5.2, Claude Fable 5.1 and Claude Fable 5
- Claude Mythos 5.2, Claude Mythos 5.1 and Claude Mythos 5
- Claude Opus 4.8 and later
- Claude Sonnet 5.5 and later
- Claude Haiku 5.5

Claude Sonnet 5 does not support it. The list is compared with the agent's primary model only.